# SDK beta milestone in MCP

SDK beta is a milestone of the Model Context Protocol (MCP) release cycle that falls 1.5 months before a specification release. At this milestone, Tier 1 SDKs publish betas that support the frozen specification. It comes after the soft freeze, which fixes the release scope 2.5 months before release, and ahead of the hard freeze, which restricts changes to critical fixes 1 month before release.